**Q: Someone on Claude has a profile pretending to be me. Where do I report that?**

Impersonation breaks the rules for Claude usernames and profiles (in beta on Ultra plans), and you can report it from the profile itself:

1. Open the profile.
2. Click the three dots, then select "Report."
3. Follow the steps.

The same route works for any username or profile that breaks the rules. Two situations call for Anthropic's reporting form instead: when you can't open the profile, and when your concern is about a trademark or copyright.